One shared object describes every file transfer in a game-mod manager's agent. It uses `-1` for an unknown size, copies multi-line browser messages as they come, and sends all of its fields each time.

That object breaks the entry rules of the browser use tool (`browser_toolset_20260801`), where downloads are reported in `browser_state.state_changes`. An entry carries only the fields its `type` declares:

- `download_started`: `download_id`, `url`
- `download_completed`: those two, plus optional `path` and `size_bytes`
- `download_failed`: those two, plus optional `error`

`size_bytes` is a non-negative integer, so omit it when the size is unknown. `download_id` must be non-empty. `download_id`, `url`, `path` and `error` are each limited to 4,096 characters and may contain no control characters or Unicode line or paragraph separators. A newline is a control character, so flatten multi-line messages before putting them in `error`.